# How to check agency devices before deploying Claude Code with Claude for Government

In Claude for Government, the Claude Code command-line tool is in early access. Administrators connect it by placing managed settings on each device, which direct users to a gateway sign-in. Existing configuration on those devices can conflict with this setup, so work through these checks before rollout.

**1. Clear earlier cloud provider selections.** Look in each user's environment and Claude Code settings for a provider chosen in the past, such as Amazon Bedrock. That choice stays in force any time Claude Code holds no gateway sign-in for the user, which includes the period before the first sign-in and the period after a sign-in expires. At those times Claude Code talks to the old provider and does not demand the gateway sign-in. Delete the selection from every device you prepare for Claude for Government.

**2. List any dependence on six settings that get switched off.** When a user has signed in, the organization's settings (those set on the **Config** page) disable the following Claude Code settings, no matter where they are defined:

* `apiKeyHelper`
* `proxyAuthHelper`
* `awsAuthRefresh`
* `awsCredentialExport`
* `gcpAuthRefresh`
* `otelHeadersHelper`

**3. Escalate a proxy dependency early.** Find out whether your proxy requires `proxyAuthHelper`. If it does, bring this to your Anthropic representative ahead of deployment, since the setting is among those disabled at sign-in.

**4. Remove a user's `apiKeyHelper` entry.** If one remains in a user's settings before sign-in, Claude Code exits with `Administrator policy requires a Cloud gateway sign-in on this machine`. Delete the entry, then start `claude` and sign in.